"Earlier models," in the context of Claude structured outputs, means Claude Mythos Preview together with every model whose version number is 5.5 or lower. Claude Haiku 5.5 and Claude Fable 5.2 both belong to this group. Structured outputs constrain what Claude writes to a JSON schema, through JSON outputs or strict tool use. Models in the group behave differently from later ones in four areas: how responses come back, which schema rules apply, which complexity limits a request must respect, and how schemas are cached.